**Shared folders for artifacts**

A shared folder is one way to share a Claude Code artifact, the live page a session publishes to claude.ai, on Team and Enterprise plans. You move the artifact into a folder that you own or are an editor of. The move is done on the Artifacts page at claude.ai/artifacts, which is available if you can use claude.ai chat. After the move, everyone with access to the folder can open the artifact, and the folder's owner and editors can change it.